**A check to make before the first request**

Before an application starts calling a Claude Platform workspace that runs the Enterprise Frontier Safeguards beta, confirm one setting, because later review by your team rests on it. Suppose a batch of requests goes out during a stretch when the setting is off: those requests have no Transcript, and your reviewers can't examine them afterward. The setting is the Compliance API, and it needs to be on from the start and remain on.